# Design note: a streaming support chat on the C# thread helper

**Context.** The service runs long support chats through the Claude Messages API. It uses message threads (beta), where the server holds a conversation for a short time and later requests carry only new messages. The C# SDK includes a thread helper from `Anthropic` 13.2.0.

**Construction.** Each chat gets a helper from `client.Beta.Messages.Thread(new ThreadCreateParams { ..., Messages = [] })`. That method is an extension in `Anthropic.Helpers.Beta`, and `Messages` must be set because it is required. Turns go out through `await thread.Send(...)`.

**Streaming rules the service owns.**

- Whenever a turn is streamed, the service either consumes the stream completely or closes it. That leaves the thread free for the customer's next message.
- A stream that drops midway gets no automatic retry from the helper. The service calls `Send` with no messages, which re-sends the interrupted turn.

**Error policy.** A helper with default settings surfaces both `thread_fingerprint_mismatch` (a fixed field such as `model` changed) and `thread_unsupported_request` to the caller. The service opts into `continue_unthreaded`, so that after `thread_unsupported_request` the helper sends the current turn and all later ones with no `thread` field. It keeps a handler for fingerprint mismatches.

**Unstorable conversations.** The helper replays the full conversation when a thread is not found. A second `thread_not_found`, on the continue request directly after that replay, marks a conversation the API can't store. The `continue_unthreaded` setting covers this case too by abandoning `thread` from that turn onward. A helper created without it would resend the entire conversation as a replay on each turn.